Location and Maps in Claude for Android requires permission whenever Claude needs to access the user's location, and members of Team or Enterprise plans can't use the location tool at this time. Health Connect, Android's platform for health and fitness data, also requires permission, and Claude requests access to specific health data categories when it needs them. Health features are in beta on Pro, Max, and Ultra plans only, require Android 14 or later, and are limited to users in the US.